**Q: If Claude Code searches live files instead of an index, I'm guessing there's a catch on huge repos, like it needs hints about where to look. Am I right?**

You are. Anthropic's May 2026 large-codebase article says agentic search, in which Claude Code reads files and follows references itself, avoids stale results because there is no embedding pipeline or centralized index, and each developer's instance works from the live codebase. The tradeoff is that it works best when Claude has enough starting context to know where to look. That context comes from CLAUDE.md files (context files read automatically each session) and skills (expertise loaded on demand). Anthropic warns that asking it to find all instances of a vague pattern across a billion-line codebase will hit context-window limits before the work begins.